**Why quota drains faster with parallel background sessions**

Ten Claude Code agents working at once draw down your quota at about ten times the pace of a single agent. Moving work into the background doesn't change how it is counted: each background session uses subscription usage just as a session you are typing into would. This is one of the listed limitations of agent view, the research preview screen for dispatching and watching many sessions, where rate limits apply as usual.